**When `#add_tools` and `#remove_tools` changes are sent (Anthropic Ruby SDK)**

`#add_tools` and `#remove_tools` on the Anthropic Ruby SDK's beta tool runner (`inline-tools-2026-09-15` beta) send tool changes as a message, at a time that depends on when they were called. Changes made while you handle a message go out together as one `role: :system` message, in the order you made them, right after that turn's tool results. Changes made before the first request follow the initial messages. After a paused turn (`pause_turn`), the turn is sent back as it came, and the changes go out with the request after that.